**`JSONValue`, `RequestId` and `ProgressToken` in MCP**

`JSONValue`, `RequestId` and `ProgressToken` are three union types among the common types of the Model Context Protocol (MCP) schema, version 2026-07-28. `JSONValue` covers six kinds of value: a string, a number, a boolean, null, a `JSONObject` or a `JSONArray`. `RequestId` is the ID that uniquely identifies a request in JSON-RPC. `ProgressToken` associates progress notifications with the original request. The last two types accept the same pair of forms, a string or a number.

```typescript
JSONValue: string | number | boolean | null | JSONObject | JSONArray
RequestId: string | number
ProgressToken: string | number
```